Someone who runs Claude Code on more than one machine, or who also uses cloud sessions (Claude Code sessions that run on cloud infrastructure rather than locally), may want Claude to reach those other sessions. Claude Code supports this: Claude can message the user's cloud sessions as well as the user's sessions on other machines. The name of this feature is cross-session messaging.